"Prioritize calling tools in parallel whenever possible" is one instruction in a system prompt meant for Claude API applications on Claude 4 and later models where default parallel tool use isn't enough. Its final sentence sets which way Claude should lean: "Err on the side of maximizing parallel tool calls rather than running too many tools sequentially." Both lines belong to the stronger parallel tool use prompt, which opens with the tag `<use_parallel_tool_calls>` and ends with `</use_parallel_tool_calls>`.